**Q: My Claude Agent SDK hook has spotted a tool call it shouldn't let through. What exactly do I return to stop it?**

From a `PreToolUse` hook, which runs before the tool call, return an object containing `hookSpecificOutput` with three fields. Set `hookEventName` to the input's `hook_event_name`, set `permissionDecision` to `"deny"`, and give a `permissionDecisionReason`. In Python:

```python
async def protect_env_files(input_data, tool_use_id, context):
    file_path = input_data["tool_input"].get("file_path", "")
    if file_path.split("/")[-1].lower() == ".env":
        return {
            "hookSpecificOutput": {
                "hookEventName": input_data["hook_event_name"],
                "permissionDecision": "deny",
                "permissionDecisionReason": "Cannot modify .env files",
            }
        }
    return {}
```

The TypeScript SDK uses the same field names. The path check shown here splits on `/`, so it misses Windows paths such as `C:\project\.env`, which use backslashes.